**Telling Claude that memory holds two XML files**

Say `/memories` contains a guidelines file and a refund policy, and Claude asks what is stored. The recommended text gives a header, a row for the folder, and a tab-separated row for each file:

```text
Here're the files and directories up to 2 levels deep in /memories, excluding hidden items and node_modules:
4.0K	/memories
1.5K	/memories/customer_service_guidelines.xml
2.0K	/memories/refund_policies.xml
```

A dot-prefixed file, a `node_modules` folder, or anything beyond 2 levels would not appear, and sizes stay readable (`1.2M` for a large file). This is the directory result of `view` in the Claude API memory tool.